A meeting brief is grounded instead of generic when Claude knows precisely where to look for each meeting. In Claude Cowork, a meeting-prep prompt achieves this by naming four things: the previous time the group met, Slack threads related to the meeting, attached docs, and open items the user still owes. The technique is simply to list the sources inside the prompt.